**Why `::/0` is not a way to deny IPv4 in srt**

Writing `::/0` looks as though it would catch IPv4 answers too, since it spans the IPv4-mapped block `::ffff:0:0/96`. Whether it does depends on the runtime: some match IPv4 answers against such a broad IPv6 range and others do not. In Anthropic Sandbox Runtime (srt), the dependable approach is to give IPv4 ranges their own entries next to the IPv6 ones in `network.deniedResolvedAddresses`, the list of addresses allowed hostnames must not resolve to.